**Q: I'm new to the Zoom Meeting SDK on Windows. When a person types captions by hand during a meeting, how does the Zoom plugin's sample code pick that text up?**

Typed captions, which the Meeting SDK calls manual closed captions, arrive through `onClosedCaptionMsgReceived`. In the Windows captions example of the Zoom plugin (anthropics/knowledge-work-plugins repository), this method receives the caption text, the sender's ID and a time value. It acts only when `ccMsg` is non-null. The text is wrapped in a `std::wstring`, converted to UTF-8 by the example's `wstringToUtf8` helper and printed with a `[CC]` prefix. If the optional caption callback `m_onCaption` is set, it then gets the wide string and `sender_id`.

```cpp
void ClosedCaptionControllerEventListener::onClosedCaptionMsgReceived(
    const zchar_t* ccMsg,
    unsigned int sender_id,
    time_t time
) {
    if (ccMsg) {
        std::wstring wstr(ccMsg);
        std::string utf8 = wstringToUtf8(wstr);
        std::cout << "[CC] " << utf8 << std::endl;

        if (m_onCaption) {
            m_onCaption(wstr, sender_id);
        }
    }
}
```